Noor runs a one-person content studio. Her recurring chores include tidying audience spreadsheets, reformatting stacks of client documents, pulling numbers from another tool, and adjusting images. She wonders which of these Claude could take over in a repeatable way.

All four match what scripts in a Claude skill can handle. A skill is a playbook that teaches Claude a workflow, and its scripts are executable code files that Claude runs. They can do data work, such as cleaning data, running calculations, and creating charts or dashboards. They can do document work, such as batch editing and applying formatting. They can provide integrations that connect the skill to other tools, for example fetching data from external sources. They can also process media by transforming images, editing videos, and generating audio. Noor describes the tasks while creating a skill through conversation, and Claude writes the code.